**Why follow-up requests may go straight to the fallback model**

Once a conversation on the Claude Messages API has been handed from a declining model to a fallback model, another try on the first model is likely to be declined. For about 1 hour, the API can bypass that attempt and route the conversation's later requests to the fallback model from the start. In server-side fallback, which is in beta, this shortcut is known as sticky routing.